**Comparing context-management configs by experiment**

To find good settings for compaction (summarizing history), tool-result clearing (dropping old tool output) and memory (cross-session notes) in the Claude API, build a test harness. Try several configurations, chart context size per turn for each one together, and track task quality, latency and token spend. This Python snippet compares two runs, `baseline` and `combo_run`:

```python
print(max(t for _, t in baseline.token_trajectory))
print(max(t for _, t in combo_run.token_trajectory))
print(baseline.tool_counts.get("read_file", 0))
print(combo_run.tool_counts.get("read_file", 0))
```

The `token_trajectory` and `tool_counts` values, along with `events`, are what the Claude Cookbook's example agent loop, `run_research_session`, returns.